**Bedrock manifest keys: `aws_role_arn`, `aws_region`, `entra_sso=1`**

`aws_role_arn` and `aws_region` are the keys that the Bedrock path puts in the Claude Office add-in's manifest. The role ARN has the form `arn:aws:iam::<account>:role/ClaudeBedrockAccess`, and the setup prints it after the IAM calls:

```bash
echo "aws_role_arn: arn:aws:iam::${ACCOUNT}:role/ClaudeBedrockAccess"
```

The manifest also needs `entra_sso=1` when it is generated, because Bedrock uses the Entra ID token as the STS web identity.